**A calendar app that keeps losing the event name**

Priya builds a calendar app that asks Claude Opus 5 to pull an event's name and date out of an email. Her prompt says to answer in JSON, yet some replies call the first field `title` while her code looks for `name`. She has been adding a special case for each new spelling.

Asking for JSON only in the prompt lets field names vary from one reply to the next. The Claude API feature for this is structured outputs. Priya lists `name` and `date` in a JSON schema, which describes each field and its type, and sends that schema in the request's `output_config` parameter. She then checks `stop_reason` in the response, because Claude might stop before the JSON is complete. Only a value of `end_turn` means that Claude finished and the JSON can be used.